**`cwd` in the Claude Agent SDK vulnerability detection agent**

The `cwd` option of `ClaudeAgentOptions` in the Python Claude Agent SDK sets the target directory that the agent explores with the built-in `Read`, `Grep` and `Glob` tools. The Claude Cookbook's vulnerability detection agent tutorial (April 22, 2026) aims it at a folder holding `canary.c`, a small sample file with planted bugs. Pointing `cwd` at a real checkout moves the agent onto a real repository. You must be authorized to assess any real code that you target.

```python
from claude_agent_sdk import ClaudeAgentOptions

options = ClaudeAgentOptions(
    model="claude-opus-4-7",
    cwd="/path/to/real/checkout",
    allowed_tools=["Read", "Grep", "Glob"],
    disallowed_tools=["Bash"],
)
```